**Productive struggle in social studies scaffolding**

Anthropic's `k12-lesson-differentiation` skill, published in the GitHub repository anthropics/k12-teacher-skills, adapts a lesson into below, at and above proficiency-level versions. Rule R4 of its social studies reference governs the supports given to below-level students. The stated goal is to preserve productive struggle, not to eliminate it. A scaffold should support thinking without revealing answers or collapsing the historical or civic reasoning that the standard requires. The rule supplies a test: does the scaffold leave the disciplinary thinking to the student, or does it perform that thinking for the student? A support that performs the thinking is not a scaffold.

Five practices are named as failure modes. Single-cause simplification reduces complex historical causation to one factor and undermines the thinking the standard demands. Answer-embedded questions give away the historical interpretation in their wording. Fill-in-the-blank narratives ask students only to insert pre-given facts. Presentism framing simplifies by applying modern values without scaffolding historical context. Multiple-choice sourcing fails when the standard calls for open analysis or argument.

The acceptable supports leave the reasoning open. Guided annotation frames such as SOAPS (Source, Occasion, Audience, Purpose, Subject) and HAPP (Historical context, Audience, Purpose, Point of view) are pre-structured with prompts, not pre-filled answers. A sentence support gives an analysis its shape: "This source shows ___ because ___. This matters because ___." Tiered texts vary reading complexity while the topic, essential question and questions stay the same across tiers. Photographs, maps and political cartoons serve as concrete entry points before text-based sources, and graphic organizers are matched to the type of thinking. A reduced source set is acceptable with an explicit transfer step, in which students analyze one source first and then apply the same thinking to the second.